**Which release of the Anthropic Java SDK knows about `contract_spend_limit_reached`? And is `billing_policy` stable yet, or still a preview thing?**

Both came in version 3.10.0 of the Anthropic Java SDK, released on 2026-11-17. That release added `contract_spend_limit_reached` as an error code on messages. It added the `billing_policy` request parameter with beta support, so what 3.10.0 delivered for that parameter was a beta feature.

Version 3.10.0 had further billing-related errors. It introduced the `user_profile_billing_not_authorized` error code, along with error codes for linked billing refusals. If your Java error handling needs to recognize any of these codes, or you want to send `billing_policy`, use 3.10.0 or later.